Identity & Access is an admin permission area in Claude Enterprise custom roles. At the View level it shows SSO and SAML configuration, verified domains, domain memberships, the IP allowlist, session settings, group definitions, role definitions, and provisioning settings. At the Manage level the member can edit SSO, manage domains, edit the IP allowlist, edit session settings, create and edit groups and roles, and configure provisioning. Like every admin permission, it applies only to members whose role is set to "Custom."